# Where Claude Code's Code Review gets its instructions

Code Review is the Claude Code feature that reviews pull requests. A team changes what it flags by committing instructions to the repository. That is the route for reducing the number of nits (minor comments), for silencing comments on generated files, and for adding a rule the team cares about.

Two kinds of file carry these instructions, and they differ in audience. `CLAUDE.md` holds project instructions, and Claude Code reads it for every task, reviews among them. Code Review also reads `AGENTS.md` files. `REVIEW.md` is addressed to reviews only: it says what the team wants flagged, at what severity, and what to skip.

## Project-wide rules

Rules that govern the whole project belong in `CLAUDE.md` or `AGENTS.md`. If a change clearly breaks one of them, Code Review can flag it, at whichever severity level suits the issue.

Which files a review reads depends on what changed. It reads the `CLAUDE.md` at the repository root, plus the `CLAUDE.md` files in the parent directories of each changed file. An `AGENTS.md` can sit in those same directories, whether or not a `CLAUDE.md` is there too.

## Review-only rules

The contents of `REVIEW.md` reach several stages of a review. Both the agents that find issues and the agents that verify them receive it as the repository's review instructions, next to Code Review's default review guidance. The step that writes the final review then consults it before settling severity and writing the summary.

`REVIEW.md` should contain only instructions that change review behavior. General project context stays in `CLAUDE.md`.